**Change request: issue a fresh Console Admin API key for the Activity Feed reader**

*Reason for the change.* Our Claude Console organization is a linked organization, meaning that it sits under a Claude Enterprise parent organization. It has accepted the Enterprise Frontier Safeguards (EFS) and Enterprise Data Controls terms. Acceptance turned on the Compliance API for our organization and started recording its activity. We can't turn the API off ourselves.

*Who is affected.* Only our organization. Accepting the terms doesn't enable anything for the parent or for the other organizations under it. If the parent turns on the Compliance API later, a key for the parent will be able to read our activities, earlier ones included.

*Why the existing key is unsuitable.* A Console Admin API key (prefix `sk-ant-admin01-`) has scopes that depend on when it was created, and ours predates the acceptance. An older key can fail with "Insufficient scope: Activity Feed" or "Key not restricted to the organization".

*Proposed work.*

1. Create a new Console Admin API key now that the terms are accepted.
2. Open the Compliance page at `platform.claude.com/data-controls/compliance` and confirm that the **Compliance API** toggle is locked on.
3. Call the Admin API's Get Compliance Settings endpoint with the new key and confirm that `state.type` in the response is `enabled`.
4. Move the Activity Feed reader to the new key.

*What the new key can reach.* It is restricted to our organization and can't read the other organizations under the parent. Reviewers should also know that creation time can add access: a Console Admin API key created while the Safety Cases API is available also gets the scopes for Safety Cases.